**Rapid7 Bulk Export plugin for Claude: every SQL query hits Rapid7's API live, correct?**

No, the queries run against a local copy of the data. The Rapid7 Bulk Export plugin, listed in the Claude marketplace, works in three stages. First it connects to the Rapid7 Bulk Export API and fetches vulnerability and asset data. Next it loads that data into a local DuckDB database. Finally it exposes SQL query tools for AI-powered security analysis, so the SQL is aimed at the DuckDB database that holds the exported data. The Rapid7 API is where the data comes from, and DuckDB is where it sits for querying.